**`McpServerConfig` (TypeScript Agent SDK)**

`McpServerConfig` is the type for configuring MCP servers in the TypeScript Agent SDK (`@anthropic-ai/claude-agent-sdk`). It is a union of four types, each tied to a `type` value: `McpStdioServerConfig` uses `"stdio"`, `McpSSEServerConfig` uses `"sse"`, `McpHttpServerConfig` uses `"http"`, and `McpSdkServerConfigWithInstance` uses `"sdk"` for a server that runs in-process.

```typescript
type McpServerConfig =
 | McpStdioServerConfig
 | McpSSEServerConfig
 | McpHttpServerConfig
 | McpSdkServerConfigWithInstance;
```